Verifying webhook requests in a Rivet-based Zoom integration depends on a secret, and receiver flows require it. According to the Rivet SDK reference in the Zoom plugin for Claude, that secret comes from the Zoom App Marketplace, where it is labeled Secret Token on the Feature / Event Subscriptions / Access page. The standardized `.env` key that stores it is `RIVET_WEBHOOK_SECRET_TOKEN`, written in the plugin's example file as follows:

```env
RIVET_WEBHOOK_SECRET_TOKEN="..."
```